"Data analyst" is the first archetype (starter agent pattern) in the examples bank of Anthropic's launch-your-agent skill for Claude Managed Agents. Its v0, the version built on day one, accepts a CSV or export and returns a narrative HTML report with charts covering what's interesting and what changed. The pattern is drawn from the `data_analyst_agent` cookbook. Three next directions are listed: a weekly scheduled deployment against a fresh export, living in Slack via the `slack_data_bot` pattern, and the founder's own app embedding the report.